A developer inherits two Claude Managed Agents at a drone-survey company. The report-writing agent says nothing about where its model runs. The map-labeling agent is fixed to the US, and the developer wants one benchmark run without that limit.

Both cases turn on `inference_geo`, the data residency setting for where model inference runs: `"us"` for US-based infrastructure only, or `"global"` for any available geography.

The report writer has no `inference_geo` pin in its model configuration, so it follows the workspace's default inference geo on each request. The place to look is the workspace's `default_inference_geo` setting in the Claude Console.

The map labeler has a `"us"` pin. For the benchmark, the developer supplies a per-session `inference_geo` override of `"global"`, and the moment to supply it is when the session is created. The pin in the agent's model configuration continues to serve other sessions.